Does choosing a different model, or moving between platforms, take visual agent building out of beta? It does not. Whether a developer picks claude-opus-5-6, claude-sonnet-5-6 or claude-haiku-5-5, the Claude Console agent builder is in beta, as it is on every model. On the platform side, both the Claude API and Claude Platform on AWS list beta as the status of Claude Managed Agents.